**Code review: the `match` block of a GitHub Actions federation rule**

A pull request adds a workload identity federation (WIF) rule through Anthropic's Admin API in Python. Such a rule decides which GitHub Actions tokens map to a service account. The author passes this to `client.beta.organization.federation.rules.create(...)`:

```python
match={"audience": "https://api.anthropic.com",
       "claims": {"repository_id": 123456, "repository_owner_id": 7890,
                  "ref": "refs/heads/main"}}
```

**Approved: matching on `claims`.** This is the right choice over `subject_prefix`. GitHub writes the token's subject (`sub`) in several formats, so individual claims are the better thing to match.

**Change requested: quote the IDs.** Values under `claims` are strings, and these two are integers. To double-check the numbers, run `gh api repos/OWNER/REPO --jq '.id, .owner.id'`, which prints the repository ID and the owner ID.

**Change requested: add `event_name`.** With only `ref`, the rule isn't limited to pushes, and outsiders are able to start some other events on main. Requiring `"event_name": "push"` excludes those other events.

The revised block:

```python
match={"audience": "https://api.anthropic.com",
       "claims": {"repository_id": "123456", "repository_owner_id": "7890",
                  "ref": "refs/heads/main", "event_name": "push"}}
```

**Follow-ups outside this file.** Two things remain before merge. The workflow has to request `https://api.anthropic.com` as its audience, the value that the rule names. Main also needs to be protected, because every job that a push to main starts will satisfy the revised rule.